**Q: The Claude plugin directory's validator says "Name is taken" for my plugin called `mcp`, but I can't find another plugin with that name. What gives? Would `test-plugin` work?**

**Name is taken** also covers reserved names. The developer portal blocks a `name` in `plugin.json` when the whole name is a reserved word such as `claude`, `anthropic`, `official`, `plugin`, `mcp`, or `test`, when it is a marketplace name reserved for Anthropic, or when it presents the plugin as official.

`test-plugin` isn't blocked, but a name made only of generic words is held for a reviewer under **Name may be confused with an existing listing**. You can submit, and an Anthropic reviewer reads the version before it can go live. Build the name around your own distinctive product or project name instead.